`managed-settings.json` holds organization policy for Claude Code, and since version 2.1.85 a plugin blocked by that policy can no longer be installed or enabled. Blocked plugins are also hidden from marketplace views. One release earlier, Claude Code 2.1.84 added a related control, the `allowedChannelPlugins` managed setting, which team and enterprise admins use to define a channel plugin allowlist.